At an online antiques auction house, a worker picks up each new Anthropic access event and immediately asks for evidence that it was committed. Occasionally the request comes back `404`, and the worker moves the event to a dead-letter queue for good.

That is premature. In the Access Transparency transparency log (beta, on the Compliance API), Anthropic publishes a new checkpoint, a signed statement covering all entries so far, whenever the organization's log grows. An inclusion proof shows an event at its position under a checkpoint, so `GET /inclusion` under `/v1/compliance/transparency_log/` can serve one only after a checkpoint covering that position has been published. A request arriving earlier receives `404`.

The covering checkpoint normally follows very shortly after the event appears. The worker should wait a short delay and request the proof again instead of giving up on the first miss.